# What a self-hosted session can be given to work with

A session in Claude Managed Agents (beta) can receive material through *resources*, which are items attached to it such as a file, a GitHub repository or a memory store. When the session targets a self-hosted environment, where a worker on your own infrastructure runs the tool calls, the choice narrows to a single type.

| Resource type | Self-hosted environment |
|---|---|
| `memory_store` | Supported |
| `file` | Rejected |
| `github_repository` | Rejected |

Including either rejected type makes the API return a 400 error:

```text
Environment env_... is a self-hosted environment. `resources` are not supported with self-hosted environments.
```

The wording is broader than the rule. It speaks of `resources` as a whole and never says which type caused the rejection, so a reader might wrongly conclude that memory stores are excluded as well. Scheduled deployments that target a self-hosted environment are bound by the same rule.

Input files therefore arrive by another path. Suppose an agent should clean up a CSV export that differs for every run. A `file` resource isn't available to carry it, so you stage the files for the session instead.

Tools from MCP servers are less restricted. A self-hosted session can use a public MCP server or a private one that Anthropic reaches through an MCP tunnel into your network. Pairing the self-hosted sandbox with a tunnel is the setup for keeping both execution and tool access inside your boundary. If you'd rather not run a tunnel, wrap the MCP server as custom tools and have your worker serve them.